Sandboxing sessions under Claude Code's `claude remote-control` is done by setting `sandbox.enabled` in settings, and a command-line flag will not do it. Two flags once existed on that command but did nothing, so version 2.1.300 took them out, and the command now exits with an error when given either. The removed flags are `--sandbox` and `--no-sandbox`.